**The app closed after the update click on Windows and didn't come back**

An accountant named Dwayne clicks the update prompt in Claude Desktop on his Windows laptop. The app closes, nothing reappears, and he opens a ticket saying that the update broke it.

Nothing is broken. His company runs a third-party (3P) deployment with `disableAutoUpdates` set and installs new versions itself. Under that setting, Claude Desktop on Windows shows **Relaunch to update** for installs from the `.msix` package once a newer version is on the device. Clicking it closes Claude Desktop, and Windows may then open the newer version, but it doesn't always do so. If Claude Desktop stays closed, opening it again gives the newer version. The technician tells Dwayne to start Claude Desktop by hand, and notes in the rollout message that the app can stay closed after the click.